A developer who wants to script bucket setup for the Enterprise Frontier Safeguards (EFS) beta on Claude Platform cannot skip the Claude Console entirely, because the setup file still comes from there. The Console can also connect the bucket, key, and roles that you created for customer-owned storage. For handling registration, activation, and attachment of the bucket in code, the interface to use is the Admin API.